**Briefing: where risk and safety appear in FDA-Clinical-Protocol-Template.md**

*Subject:* the protocol template bundled with the clinical-trial-protocol skill in Anthropic's anthropics/healthcare GitHub repository. The skill's README says its protocols are preliminary and do not constitute official FDA or Institutional Review Board (IRB) determination or approval.

*Early in the protocol.* Section 1, Protocol Summary, gives the Synopsis, Schema and Schedule of Activities (SoA). Section 2, Introduction, presents the Study Rationale and Background and then a Risk/Benefit Assessment (2.3). That assessment is split into Known Potential Risks (2.3.1), Known Potential Benefits (2.3.2) and Assessment of Potential Risks and Benefits (2.3.3).

*In the assessments.* Section 8, Study Assessments and Procedures, has four parts: 8.1 Efficacy Assessments, 8.2 Safety and Other Assessments, 8.3 Adverse Events and Serious Adverse Events, and 8.4 Unanticipated Problems.

*Adverse events.* Subsection 8.3 is broken into nine headings:

- 8.3.1 Definition of Adverse Events (AE)
- 8.3.2 Definition of Serious Adverse Events (SAE)
- 8.3.3 Classification of an Adverse Event
- 8.3.4 Time Period and Frequency for Event Assessment and Follow-Up
- 8.3.5 Adverse Event Reporting
- 8.3.6 Serious Adverse Event Reporting
- 8.3.7 Reporting Events to Participants
- 8.3.8 Events of Special Interest
- 8.3.9 Reporting of Pregnancy

*Unanticipated problems.* Subsection 8.4 is kept apart from adverse events and has three headings of its own: the definition of unanticipated problems (UP) in 8.4.1, unanticipated problem reporting in 8.4.2, and reporting unanticipated problems to participants in 8.4.3. Reporting to participants thus appears twice in Section 8, once for events under 8.3 and once for unanticipated problems under 8.4.